**Everyone says "create the agent once and reuse the ID" for Claude Managed Agents. Where is that ID supposed to live between runs?**

There are two approaches in Managed Agents, which is in beta.

With the `ant` CLI, you define the agent as a version-controlled file and sync it with `ant apply`. That command records the agent's ID in `claude-lock.json`. From then on, change the agent by editing the file and re-running `ant apply`, because an update made outside the files makes the next `ant apply` refuse to run.

Alternatively, write a guarded setup script that calls `agents.create()` and persists the returned ID in a config file, an environment variable or a secrets manager.

Whichever you choose, every run loads the ID and calls `sessions.create()`.